**Q: Since the orchestrator picks the subtasks itself, I can get away with a bare-bones prompt, can't I?**

That assumption is risky. In the orchestrator-workers pattern, the orchestrator LLM analyzes a task and writes the subtask descriptions that worker LLMs then execute. The Claude Cookbook's Python recipe "Orchestrator workers" (December 19, 2024) lists a failure mode at this very step: the orchestrator might not break the task down optimally. For that reason it calls prompt engineering critical.

Each worker receives the original task, its own subtask type and description, and any additional context, so the orchestrator's plan shapes what every worker does. If the split looks poor, modify the orchestrator prompt to guide decomposition for your domain, or experiment with asking for more or fewer subtasks.